**Four triggers for deeper demand-letter questions**

Four demand types count as material on their own: `cease-desist`, `breach-cure`, `employment-separation` and `preservation`. Money is a second trigger, met when the amount sought reaches or exceeds the medium-severity band set in the practice `CLAUDE.md` risk calibration. A recipient who is a customer, competitor or frequent adversary under the `CLAUDE.md` landscape is a third, and passing the `--full` flag is the fourth. Meeting just one is enough to bring up the strategic block, the extra questions on leverage, tone and privilege in `/demand-intake`, a skill in the litigation-legal plugin of Anthropic's claude-for-legal repository.